**Finding the reason a Safety Case closed**

*Q: The JSON in our bucket has an empty reason for a closed case. Is there another place to find out why it closed?*

Yes, on Claude Platform. Read the Safety Case through the Safety Cases API, which gives a reason every time.

Enterprise Frontier Safeguards (beta) writes each Safety Case, a request for your team to investigate a set of messages, as a file under `review-cases/` in your Case bucket. That file can have `status.type` set to `closed` while `status.reason` is `null`, and this can occur even if Anthropic has your response. A practical order is to read the file first, accept `status.reason.type` of `responded` as confirmation of receipt, and turn to the Safety Cases API whenever the reason is `null`.